**Anthropic Java SDK 2.67.0: Managed Agents sessions and MCP tunnels**

Anthropic Java SDK 2.67.0, released on 2026-09-30, added a refusal stop reason and `stop_details` to Managed Agents session idle events. Session errors in Managed Agents gained repository error types. For the MCP (Model Context Protocol) tunnels beta, Tunnel gained a read-only `transport` object, and the create response began returning the one-time relay `token`.